**Something to run end to end with a chat UI**

Short snippets show individual calls, but seeing Claude Managed Agents (beta) operate behind a real chat interface takes a whole application. Three exist. A team on CopilotKit with AG-UI wants `managed-agents/copilot-kit-ag-ui`; one building from assistant-ui primitives wants `managed-agents/assistant-ui`; and one using Vercel's Chat SDK wants `managed-agents/chat-sdk`. All three are complete and runnable, and they live in Anthropic's GitHub repository `anthropics/claude-quickstarts`.